"Our scripts finish in two seconds, so the time is negligible," wrote the developer of a knitting-pattern resizer in a cost estimate. The app also attaches the knitter's pattern file to every message, including simple greetings.

Both habits run into the time-based billing of Claude's code execution tool, the sandboxed container where Claude runs Bash commands and works with files. This billing applies to Claude API requests that lack `web_search_20260209` or `web_fetch_20260209` (or later versions).

First, execution time has a minimum of 5 minutes, so a two-second script cannot be estimated at two seconds. Second, when files are included in a request, execution time is billed even if Claude never calls the tool, because the files are preloaded onto the container. The developer should build the 5-minute floor into the estimate and include the pattern file only in requests that need it.